**Q: Where is the DM toggle for Claude Tag in Slack? I found the Direct messages row, but Edit is unavailable.**

Go to `claude.ai/admin-settings/claude-tag`, select **Edit** on the **Direct messages** row, and turn **Allow direct messages** on or off in the dialog that opens. The change saves as soon as you flip the toggle, so it takes no further confirmation step from you. Only an Owner of the Claude organization can change this toggle.

For the unavailable button, look at **Enable Claude Tag in Slack**, the switch on the same page. **Edit** can't be selected while that switch is off, so it has to be on before you can open the dialog.